Whether a Zoom App should change one person's video or the whole meeting view decides which Layers API mode fits. Control of the entire meeting view is the job of immersive mode in the Zoom Apps SDK. When the change should touch only the individual user's camera feed, while still being visible to everyone else on that user's video, the mode to use is camera mode, as the Zoom plugin in Anthropic's knowledge-work-plugins repository describes it.